A consultancy keeps fourteen plugins in one GitHub repository, and Priya is listing them in Anthropic's directory. Each plugin folder is its own submission, so she is working through them one by one in the developer portal at claude.ai/directory/manage. After several, she notices that two weren't meant to be public. Her plan is to pull those two back and use the freed slots for others the same afternoon.

Withdrawing doesn't free a slot. The directory has a limit of 10 submissions per 24 hours, and a withdrawn submission still counts toward it. Priya can select **Withdraw submission** on each of the two, which takes them out of scanning and review so nothing is published, but both remain in her count. She should confirm each folder before submitting it and spread the fourteen across more than one 24-hour period.